Among its associated APIs, the Zoom classic OAuth scope `phone:write` covers deletion of call records and several update calls. The Zoom plugin for Claude, in the anthropics/knowledge-work-plugins repository, lists four deletion APIs under it: "Delete a user's call log", "Delete a user's call history", "Delete a call recording" and "Delete a voicemail". Its classic scopes reference also places "Update Voicemail Read Status", "Update Recording Status" and "Update Auto Delete Field" under this scope.